At Morgan Stanley Fund Services (MSFS), which handles back-office operations for hedge funds, client-specific rules and exceptions add steps to the workflows teams navigate each day. Anthropic's December 18, 2026 article said Claude-powered agents can help handle those rules, investigate exceptions, and work through complex processes; the agents MSFS was embedding run on Claude Opus 5.5. Since administration typically demands more manual work as hedge funds grow more complex, MSFS uses agents to take on that work and serve clients faster as they grow.